**I can see our rate limits in the Claude Console. What do I need to ask for higher ones?**

On Claude Platform on AWS, viewing and requesting are treated differently on the **Rate limits** page. Viewing limits bypasses IAM action checks, which is why you can see the numbers. **Request higher limits** is checked against IAM, and it involves three requirements:

1. `ListAccountRateLimitIncreaseRequests` authorizes seeing the button.
2. `CreateAccountRateLimitIncreaseRequest` authorizes sending the request.
3. The button also requires the Admin role in the Claude Console.

A principal with the Developer role therefore can't use the button even with both actions granted. The two actions belong to the `aws-external-anthropic` namespace and need `Resource: "*"`.